**Q: Options for text in a Zoom Team Chat card? I need plain text, a heading and some bold or code formatting.**

There is one component for each need, as listed in the Zoom plugin's message card reference. Use `message` for plain text. Use `header` for title text, which accepts an optional `style` object. Use `styled_text` when you want markdown-like styling inside the string itself.

```javascript
{ "type": "message", "text": "Hello, this is plain text" }

{
  "type": "header",
  "text": "Main Heading",
  "style": { "bold": true, "italic": false }
}

{ "type": "styled_text", "text": "**Bold** *italic* `code`" }
```

All three keep their content in a `text` field. The difference lies in where formatting is set: `header` takes it from the `style` object, while `styled_text` takes it from the markup in the text.